`user.message` events can steer a Claude Managed Agents (beta) session in the middle of an outcome, the loop in which the agent iterates on a goal while a grader scores it against a rubric. Steering is allowed but optional, and its purpose is to nudge direction. It should not be spent on "keep going" prompts, because the agent already knows to continue until the outcome reaches a terminal result.